# A handover conversation: bringing your own server certificate after a setup token exists

Two engineers discuss a Claude Enterprise MCP tunnel on Docker Compose. The team chose "Your own server certificate", the option for keeping the certificate authority (CA) key out of the deployment.

**The Owner already made a setup token. Can we ignore it?**
No. With your own certificates, revoking that token comes first, along with a check of the tunnel's CAs. Revocation doesn't remove a CA that the token added.

**Can our general-purpose CA sign the certificate?**
The CA has to be dedicated to the tunnel. Someone holding a connect token could impersonate our proxy if they obtained a certificate for the tunnel domain from our CA. Create a self-signed root that meets the CA certificate requirements, save it as `ca.crt`, and add it to the tunnel with an Owner.

**And if one exists from an earlier install?**
When a CA made for this option is active on the tunnel, use it. A new CA would occupy one of only two places.

**Which names go on the server certificate?**
Issue `tls.crt` and `tls.key` directly from the CA. Name the wildcard `*.<your-tunnel-domain>`, or else every route's hostname, for instance `docs.abc123.tunnel.anthropic.com`.

**What happens on the host?**
Check the server certificate first, and stop unless it passes. Then delete the `setup` service from `docker-compose.yaml` and hand the files to the proxy:

```bash
sudo install -m 0600 -o 65532 -g 65532 /path/to/tls.crt /path/to/tls.key data/
```

**Who renews it?**
We do. This deployment has no setup component and no renewal job, so renewing before expiry is our task.